**Which model read, and which model led**

Two models split the work when a set of SEC filings was distilled into a wiki on Claude Managed Agents. Reading went to agents running Claude Haiku 5.5. Claude Sonnet 5.5 ran the lead agent and also served as the raw-documents baseline, which answers by searching the filings themselves instead of the wiki. This pairing is the default configuration of the knowledge-wiki quickstart (`managed-agents/knowledge-wiki` in anthropics/claude-quickstarts), and it is the one its recorded run used.